"Does it read letters or words?" asks a new hire working on a mountain-weather app that has Claude rewrite forecasts full of accented village names and snowflake symbols. She wants to know which unit to think in.

The unit is the token, the smallest individual unit of a language model. A token has no single shape: it may correspond to a whole word, to a subword (a piece of a word), to one character, or, in the case of Unicode, even to a byte. When the app gives Claude a forecast to evaluate, the series of characters is encoded into a series of tokens, and the model processes those. Neither a letter count nor a word count therefore describes the input exactly. Characters per token depend on the model and the language, and token counting, run with the planned model, supplies the exact figure.